**Two similar tools, and the call goes to the other one**

Picture a weather app on the Claude API with `get_forecast` and `get_current_weather`. A user asks about tomorrow, and the call lands on `get_current_weather`. Look at the wording first: if both tools are described only by what they return, little separates them. Rewriting them to state when each one applies (future dates for one, present conditions for the other) addresses the likely cause, which is ambiguity in the tool descriptions.